**Decision guide: matching a task to a Sendcloud tool in Claude**

The Sendcloud plugin for Claude, listed in the Claude marketplace, exposes the Sendcloud shipping platform as named tools. This guide matches tasks to tools in three areas, reading each tool's purpose from its name.

**If the task concerns contracts**
- To create one, the tool is `contracts_scp_post_create_contract`.
- To see them all, use `contracts_scp_get_all_contracts`; for one in particular, use `contracts_scp_get_specific_contract`.
- An update goes through `contracts_scp_patch_contract`, and a removal through `contracts_scp_delete_contract`.
- Contract schemas come from `contracts_scp_get_all_contracts_schemas`.

**If the task concerns checkout or duties**
- A duties and taxes calculation is created with `duties-and-taxes_Create_a_duties_and_taxes_calculation`.
- Delivery options for dynamic checkout have two tools, a get version named `dynamic-checkout_checkout_api_get_delivery_options` and a post version named `dynamic-checkout_checkout_api_post_delivery_options`.

**If the task concerns event subscriptions**

This group works on two kinds of object, connections and subscriptions, and offers get, list, patch and delete operations for each.
- Listing is done by `event-subscriptions_scp_get_list_connections` or `event-subscriptions_scp_get_list_subscriptions`.
- One item is fetched by `event-subscriptions_scp_get_connection` or `event-subscriptions_scp_get_subscription`.
- Changes are made by `event-subscriptions_scp_patch_connection` or `event-subscriptions_scp_patch_subscription`.
- Deletion is handled by `event-subscriptions_scp_delete_connection` or `event-subscriptions_scp_delete_subscription`.